**Building few-shot examples with fake assistant turns, including one refusal and one tool call. Will Claude see them if I send them with the OpenAI SDK?**

The tool call, yes; the refusal, only if you write it as ordinary text. For `assistant` role messages, Claude's OpenAI SDK compatibility layer fully supports string content, content parts of type `text`, `tool_calls` and `function_call`. It ignores three things: content parts of type `refusal`, the message's `refusal` field and its `audio` field. To keep your refusal example visible, put the wording in `content`, as in this Python message:

```python
{"role": "assistant", "content": "I can't help with that, but I can suggest another approach."}
```